It is tempting to drop the client ID once a request carries a signed JWT, but the Claude Platform OAuth beta requires it even then. A `POST` to the token, revocation or PAR (pushed authorization request) endpoint that authenticates with an identity provider's JWT names the app, declares the credential type and supplies the credential. The body parameters that do this are `client_id`, `client_assertion_type` and `client_assertion`:

```text
client_id=YOUR_CLIENT_ID
client_assertion_type=urn:ietf:params:oauth:client-assertion-type:jwt-bearer
client_assertion=JWT_FROM_YOUR_IDENTITY_PROVIDER
```